"It was nearly done, and we got nothing back," reports a puzzle editor whose crossword-filling agent runs on the Claude API. The application ends any task that passes a set time, and the ended tasks return no grid at all.

That cutoff is a stop: a limit enforced from outside the model, by the code or the API. `max_tokens`, a cap on calls per task and a task timeout are all stops. Claude cannot see them, so it has no way to pace itself toward one, and a stop used alone ends the task with no answer.

Keeping the stop and adding its visible partner, a signal, works best. For a timeout, show the elapsed time; for a call cap, send a last-call message; for `max_tokens`, add a task budget. Check the target model's migration guidance before adding a signal, then run the eval.